An ordinary, non-beta Claude API call in Java involves request types and response types, and the Anthropic Java SDK groups both kinds together. A developer hunting for `Message`, `StopReason`, `Model`, the non-beta `MessageCreateParams` or any `StructuredMessage*` class will find it in one place, the package `com.anthropic.models.messages`. A wildcard import covers the whole set:

```java
import com.anthropic.models.messages.*;
```

Beta-endpoint types such as `BetaMessage` aren't included, because they belong to `com.anthropic.models.beta.messages`.